# Q&A: The investment-proposal skill in anthropics/financial-services

**What is the investment-proposal skill in Anthropic's financial services repo, and where does it live?**

It is a skill in the meeting-prep-agent plugin of Anthropic's GitHub repository anthropics/financial-services, stored at `plugins/agent-plugins/meeting-prep-agent/skills/investment-proposal/SKILL.md`. The skill gives Claude instructions for creating professional investment proposals for prospective clients. A finished proposal covers four subjects: the firm's approach, the proposed allocation, the expected outcomes and the fee structure. Its description names two situations for using it, which are pitching new clients and presenting a new investment strategy. The repository's README says that its agents draft work product for review by a qualified professional and do not make investment recommendations.

**I've installed the meeting-prep-agent plugin from anthropics/financial-services. What wording gets the proposal skill to kick in?**

The description of the investment-proposal skill lists five trigger phrases:

- "investment proposal"
- "prospect presentation"
- "pitch new client"
- "proposal for [client]"
- "new client presentation"

The bracketed word in "proposal for [client]" is a placeholder for the client. All five phrases appear in the `description` field at the top of the skill's SKILL.md file, next to `name: investment-proposal`. That same field says the skill is for pitching new clients or presenting a new investment strategy, so the triggers match those two uses.

**Am I right that Anthropic's investment-proposal skill collects information about the prospect before it drafts anything?**

Yes. The investment-proposal skill in anthropics/financial-services lays out a four-step workflow, and gathering information comes first. Step 1, "Prospect Context", collects facts about the prospective client. Step 2, "Proposal Structure", builds the proposal in six sections. In Step 3, "Customization", Claude adapts the tone and emphasis to the particular prospect. Step 4, "Output", produces the deliverables, which are a slide presentation, a PDF and a one-page summary. The order is therefore context, structure, customization and output.

**I'm new to wealth management. What should I have ready about a prospect before asking Claude for a proposal with this skill?**

The first step of the investment-proposal skill in anthropics/financial-services tells Claude to gather eight kinds of information:

- The prospect's name and household details.
- Current situation: an existing advisor or self-directed, and what prompted the meeting.
- Assets: estimated AUM (assets under management), account types, and current holdings if shared.
- Goals: retirement, wealth preservation, growth, income, education or estate.
- Risk tolerance: conservative, moderate, aggressive, or a questionnaire score.
- Constraints: ESG (environmental, social and governance) preferences, concentrated stock, illiquidity needs.
- Fee sensitivity: what they pay now.
- Competition: who else they are considering.

Current holdings are the conditional item, since they are collected only when the prospect has shared them.

**Sections and page counts for a proposal made with the investment-proposal skill?**

There are six sections in the structure that the investment-proposal skill in anthropics/financial-services defines:

| Section | Length |
|---|---|
| I. About Our Firm | 1 page |
| II. Understanding Your Needs | 1 page |
| III. Proposed Investment Strategy | 2-3 pages |
| IV. Expected Outcomes | 1-2 pages |
| V. Fee Structure | 1 page |
| VI. Getting Started | 1 page |

Proposed Investment Strategy gets the most room, and Expected Outcomes is the only other section that can run past a single page. The remaining four are each set at one page.

**I assume the opening pages from the investment-proposal skill are all firm history and credentials. Is that so?**

Only the first page is about the firm. In the investment-proposal skill from anthropics/financial-services, "About Our Firm" gives the firm overview, history and AUM (assets under management), the investment philosophy in plain English, team bios relevant to this client, and the client service model, meaning how often they meet and whom the client calls. The second page, "Understanding Your Needs", turns to the prospect. It restates their goals and concerns to show that the advisor listened, lists the key planning considerations identified in discovery, and describes what success looks like for them.

**How does Anthropic's investment-proposal skill have Claude present the actual portfolio?**

That belongs to "Proposed Investment Strategy", the third section in the investment-proposal skill in anthropics/financial-services. It gives the recommended asset allocation with a rationale and shows how the allocation maps to the prospect's goals and risk tolerance. The section also covers investment vehicles (ETFs, mutual funds, individual securities, alternatives) and tax-aware strategy (asset location, tax-loss harvesting). The allocation goes into a blank four-column table template:

```
| Asset Class | Allocation | Vehicle | Rationale |
|---|---|---|---|
| | | | |
```

No asset classes or percentages are preset in the template, and the section runs 2-3 pages.

**Does the proposal skill just show one projected return? I've seen plenty of pitch books that do.**

No. The "Expected Outcomes" section of the investment-proposal skill in anthropics/financial-services calls for projected growth under three scenarios: conservative, moderate and optimistic. It also includes the Monte Carlo probability of meeting goals, a likelihood estimated by simulation, along with two risk metrics, max drawdown and volatility. Two further items depend on the prospect. Income projections appear if the prospect is focused on retirement or income, and a comparison to the current portfolio appears if that portfolio is known. The section takes 1-2 pages.

**My prospects always ask what they'll really pay. The fee page in this skill includes fund costs on top of the advisory fee, correct?**

Correct. The "Fee Structure" section of the investment-proposal skill in anthropics/financial-services lists the advisory fee schedule, tiered if applicable, and then the underlying fund expenses as a separate item. A total all-in cost estimate follows. The page also shows how the fees compare to industry averages, and it sets out the value proposition, which the skill describes as "what they get for the fee". These five items make up a one-page section, the fifth of the six in the proposal.

**What does a proposal from the investment-proposal skill say about onboarding, especially for someone leaving another advisor?**

"Getting Started", the last section in the investment-proposal skill in anthropics/financial-services, handles this in one page. It covers the account opening process, the asset transfer timeline, what to expect in the first 90 days, and the required documents and next steps. If the client is moving from another advisor, the section adds a transition plan. The skill singles that plan out in its notes with the reason: "The transition plan matters — clients fear the disruption of switching advisors".

**I pitch very different people in a single week, from retirees to executives to folks eyeing a robo-advisor. How does the skill adapt?**

The customization step of the investment-proposal skill in anthropics/financial-services gives Claude four instructions. Tone should match the prospect, and the skill's examples are a corporate executive, a small business owner and a retiree. A concentrated stock position, if the prospect has one, should be addressed directly. When the prospect is comparing the firm to robo-advisors, which are automated investment services, the proposal should emphasize the planning and relationship value. For a price-sensitive prospect, Claude is told to lead with total value and outcomes, not just fees.

**The investment-proposal skill only makes a slide deck, right?**

It specifies three outputs, and the deck is one of them. In the investment-proposal skill from anthropics/financial-services, the final step calls for a PowerPoint presentation of 12-15 slides with firm branding. The second deliverable is a PDF leave-behind version, meaning a copy that stays with the prospect. The third is a one-page summary for the follow-up email. Output is the fourth and last step of the workflow, coming after prospect context, proposal structure and customization.

**I worry about AI-drafted pitches sounding generic or promising too much. Does Anthropic's investment-proposal skill address that?**

Both concerns appear in the notes of the investment-proposal skill in anthropics/financial-services. On generic writing, it says the proposal "should feel personalized, not templated" and should reference the prospect's specific situation. On promises, the instruction is not to oversell performance, and instead to set realistic expectations and emphasize process. The skill also says to always include disclaimers, and its examples are that projections are hypothetical and a disclaimer about past performance. That list of examples ends in "etc.", so it is not exhaustive.

**Once Claude finishes a proposal with this skill, compliance still has to see it before the prospect does. True?**

True. The investment-proposal skill in anthropics/financial-services states the rule in one line: "Compliance must review before presenting to prospects". The review therefore comes ahead of any presentation of the proposal. On timing, the skill advises following up within 48 hours with the proposal and a clear next step. The repository's README takes a similar position for its agents in general, saying that every output is staged for human sign-off and that users are responsible for verifying outputs.